Insights from more than 100,000 emails inform one email engine available through Claude, by its maker's account. The same engine is said to render in modern inboxes and legacy ones alike, with Gmail and Outlook 2003 named as the two ends of the range. Both statements come from Migma, whose email marketing plugin appears on the Claude marketplace.